No approvals, calls that finish within 325 seconds, and code in Python, TypeScript or Go: under those conditions, a Claude Managed Agents client serving real users can hand its custom tool calls to the SDK session tool runner. (Go's `ToolTimeout` changes the time limit.) Approvals through `auto` or `always_ask`, longer calls, or any other language point to the reference custom tool loop as the base to build on. Sessions that start workflow runs are a separate case, served by a loop that follows runs.